Rafael inherited a TypeScript codebase where older files declare variables one way, newer files another, and nested promise callbacks run several levels deep. He wants a stated preference for each choice.

The `references/style-guide.md` file of the sample `code-standards` skill gives three. The skill belongs to `code-quality`, the made-up example Claude Code plugin in plugin-dev's plugin-structure skill (anthropics/claude-plugins-official). For JavaScript and TypeScript, the guide says to use `const` by default, `let` when reassignment is needed, and never `var`. It asks for function expressions for consistency, and it prefers async/await over promise chains.

```javascript
const MAX_RETRIES = 3
let currentTry = 0

const calculateTotal = (items) => {
  return items.reduce((sum, item) => sum + item.price, 0)
}
```

The guide marks `var MAX_RETRIES = 3` as bad and labels a `function calculateTotal(items)` declaration as inconsistent style. Its good `fetchUserData` example awaits `db.getUser` and then `db.getOrders` instead of nesting `.then` calls.